# Valid or invalid? Reading `anthropic-beta` values for the MCP connector

Beta features of the Claude Messages API are switched on by name in the `anthropic-beta` HTTP header, and several names are separated by commas. The MCP connector, which calls remote MCP servers without a separate client, is one such beta. Its three header choices are `mcp-client-2025-11-20`, `mcp-client-2026-09-15` and `mcp-client-2026-11-21`. Here are three values to judge.

**One MCP header alone**

```
anthropic-beta: mcp-client-2026-09-15
```

This is valid, provided that your platform accepts this version. Check that before choosing any of the three.

**An MCP header plus another feature's beta**

```
anthropic-beta: mcp-client-2026-09-15,inline-tools-2026-09-15
```

This is also valid. The one-header rule covers names beginning with `mcp-client`, and betas for other features can travel alongside. This particular pair lets you add an MCP server partway through a conversation, which calls for `inline-tools-2026-09-15` together with an MCP version that supports pinned tool lists (`mcp-client-2026-09-15` or `mcp-client-2026-11-21`).

**Two MCP headers**

```
anthropic-beta: mcp-client-2026-11-21,mcp-client-2025-11-20
```

This request returns a 400 error, as does any request that pairs `mcp-client-2026-11-21` with another `mcp-client` name. Each name selects a different version of the connector, so keep just one.

**The Python SDK equivalent**

Rather than building the string, pass each name as an item in the `betas` argument of `client.beta.messages.create`. The second value above becomes:

```python
betas=["mcp-client-2026-09-15", "inline-tools-2026-09-15"]
```